**Q: Beginner here, using Python. My two `@beta_tool` functions are written. What code goes from a question to printed text, skipping the tool chatter?**

Create the Claude Python SDK's tool runner (beta), which executes your tools whenever Claude requests them, and call `until_done()` on it. That method returns Claude's final message. The example assumes your decorated functions are named `get_weather` and `calculate_sum`:

```python
client = anthropic.Anthropic()

runner = client.beta.messages.tool_runner(
    model="claude-opus-5-6",
    max_tokens=1024,
    tools=[get_weather, calculate_sum],
    messages=[{"role": "user", "content": "Is it sunny in Paris? And add 15 and 27."}],
)
final_message = runner.until_done()
for block in final_message.content:
    if block.type == "text":
        print(block.text)
```

A message's `content` is made of blocks, so the last loop prints `block.text` only for blocks whose type is `"text"`.